**My limit reset overnight, but Claude Code says the continuation didn't run. Why?**

*I have some hooks set up, if that matters.*

It can matter. When a claude.ai usage limit resets during Claude Code's automatic wait, Claude Code sends a continuation prompt asking Claude to pick the task up where it stopped. If a `UserPromptSubmit` hook blocks that continuation prompt, the wait ends and the task doesn't resume. The same happens when something fails before the prompt reaches the model. In both situations Claude Code tells you the continuation didn't run, which is the message you saw. To get going again, send a prompt yourself.